A freelance marketer named Tomasz looks after the Omnisend account of a bicycle accessories store. This week he has to prepare a new campaign, set up an automation, group a portion of the store's audience and look through the account's numbers. He would like to do that work from Claude.

Omnisend MCP, listed in the Claude marketplace, covers each item on his list. It lets users create campaigns and automations, build segments and explore their Omnisend data directly from Claude. Tomasz can therefore ask Claude to create the campaign, then to create the automation, then to build the segment for the audience group that he has in mind, and he can explore the store's Omnisend data from Claude as well. He adds it through the "Add to Claude" button at claude.com/marketplace/plugins/omnisend-mcp.